**`disabledBuiltinTools` and `builtinToolPolicy` in Chat (Claude Desktop on 3P)**

`disabledBuiltinTools` and `builtinToolPolicy` are settings that apply in Chat in Claude Desktop on third-party (3P) the same way they do in tasks and Code sessions. The one difference concerns web tools: an entry for a web tool can leave Code out, or cover Code alone. As an example of the shared reach, adding `"WebFetch"` removes web fetch from Chat conversations too, unless you route Web Fetch through your own MCP server.